**Why a browser agent needs layered defenses**

The Anthropic TypeScript SDK supports `browser_toolset_20260801`, a toolset of member tools such as `navigate`, `screenshot` and `left_click`. You supply the driver by subclassing `BetaAbstractBrowserToolset20260801` from the SDK's beta helpers. The central risk is that the pages the model visits influence what it does next. A hostile page can try to aim the browser at internal services, extract files from the host, or set off actions with real consequences.

Seven safeguards answer this, and all seven belong in place before a driver touches anything other than a throwaway profile: a `urlPolicy`, request interception in the driver, egress rules, a `filePolicy` (or `file_upload` left disabled), gating with `confirm`, isolation of the browser, and distrust of page output.

Egress rules are the network backstop. Interception does not observe every request, so the browser's container should be allowed to reach only the hosts that the task requires. The DevTools port deserves particular care: when open, it gives unauthenticated, complete control of the browser and sidesteps both the policies and `confirm`. Only the host that runs the model loop should be able to connect to it.

Isolation means one container or VM for each session. That environment has a fresh profile and no credentials, mounts nothing except the upload roots and the download directory, and shares no filesystem with other tools the model can call. The model loop, the toolset and the API key live outside it.

Whatever comes back from a page is untrusted, including titles, URLs, file names and downloaded files. Never execute such content, store it as trusted or forward it without checking. URLs arrive at the model and at `confirm` without redaction, carrying any credentials and `data:` bodies in them.